**I thought the Claude API always shrinks oversized images. Why was my browser agent's screenshot rejected?**

Automatic downscaling has an exception. Screenshots and zoom images that you return in a `tool_result` to Claude's computer use and browser use toolsets are not downscaled. When one exceeds the model's limits, the API rejects it with a validation error, so your application has to resize it first. The limits are a 2,576 px long edge and 4,784 visual tokens (28×28-pixel patches) on Claude 4.7 and later models, and 1,568 px and 1,568 tokens on all other models.

Other oversized images are downscaled by default. If you'd prefer an error for those as well, set the image block's `transformations` field.